Whether a tool call can be served is decided in the commerce-agents reference agents by the executor, at the moment the call arrives, so every registered tool is sent with every request. The list also keeps one order: built-ins in a fixed sequence (followed by `run_analysis` in the merchant builder if enabled), the `load_skill` enum sorted, then extensions as given, then `web_search` if enabled. The function that emits this list is `build_tools`, defined in each role's `tools/registry.py`.